**Q: Am I stuck with Google Fonts in a Claude Code artifact? And what would people see if the font fails to load?**

You aren't limited to Google Fonts. In an artifact, the page that Claude Code publishes to claude.ai, Claude can load a typeface from Google Fonts, and it inlines any other typeface as a `@font-face` data URI, which embeds the font in the page itself. Every typeface also gets a fallback stack, a list of substitute fonts, so the page still renders if a font doesn't load. To get a specific typeface, name it in your prompt or in your project's design system, for example with a CLAUDE.md line such as `Typography: Inter for body, JetBrains Mono for code`.